**I have several Pythons installed. Which one will the security-guidance plugin pick?**

*My `python3` points at an older release, but I also have `python3.12`. Do I need to repoint `python3` before using this Claude Code plugin?*

No repointing is needed if `python3.12` is on your `PATH`. The security-guidance plugin for Claude Code looks first for versioned interpreters, from `python3.13` down through `python3.10`. Only after those does it fall back to the generic commands `python3`, `python`, and `py -3`. In your setup `python3.12` is among the preferred names, so it wins over the older `python3`. That matters because the plugin's agentic commit review requires Python 3.10 or later, while the plugin as a whole accepts 3.7 or later.